**Finding out that a Claude Messages API stream was refused**

A streaming client of the Claude Messages API may already have received content by the time the request is declined, so it needs to know where the refusal shows up. The two relevant values, `stop_reason` (set to `refusal`) and the descriptive `stop_details` object, travel together inside one event's `delta`. That event is `message_delta`. A stream handler should inspect its `delta` for this entry:

```json
{"stop_reason": "refusal"}
```